Claude's reply and your own system's logs are the two things to inspect when you want to know whether token-based access from Slack is working. Produce something to inspect by asking Claude for a small request, and ask in a channel that the connection applies to, since a connection isn't matched anywhere else. This is how an admin confirms that a connection made under Federated agent access in Claude Tag works.